**Q: Removing a calling plan from a Zoom Phone common area is just an update to the common area, so `phone:update:common_area:admin` should be the scope, right?**

That isn't the scope listed for it. The granular OAuth scopes reference in the partner-built Zoom plugin for Claude (anthropics/knowledge-work-plugins) treats calling plans as their own resource, `common_area_calling_plan`. "Unassign a calling plan from the common area" uses `phone:delete:common_area_calling_plan:admin` or `phone:delete:common_area_calling_plan:master`. The opposite call, "Assign calling plans to a common area", uses `phone:write:common_area_calling_plan:admin` or `phone:write:common_area_calling_plan:master`. The reference lists `phone:update:common_area:admin` only for "Update common area" and "Update common area pin code".